**Checklist request: what pieces must exist before the Java SDK can run a tool for Claude Opus 5.6 automatically?**

Three, using the beta tool runner. First comes an input class whose annotations describe the tool and its field. Second is a `BetaRunnableTool` whose lambda returns `BetaToolResultBlockParam.Content`. Third is the runner, created from a client and given the tool through `addTool`:

```java
@JsonClassDescription("Search documents for relevant information")
static class SearchDocuments {
    @JsonPropertyDescription("Search query")
    public String query;
}

BetaRunnableTool searchDocuments = BetaRunnableTool.of(SearchDocuments.class, input -> {
    return BetaToolResultBlockParam.Content.ofBlocks(List.of(
        BetaToolResultBlockParam.Content.Block.ofText(
            BetaTextBlockParam.builder().text("...").build())));
});

void main() {
    AnthropicClient client = AnthropicOkHttpClient.fromEnv();

    BetaToolRunner runner = client.beta()
        .messages()
        .toolRunner(MessageCreateParams.builder()
            .model(Model.CLAUDE_OPUS_5_6)
            .maxTokens(1024)
            .addUserMessage("Search for information about the climate of San Francisco")
            .addTool(searchDocuments)
            .build());

    for (BetaMessage message : runner) {
        IO.println(message);
    }
}
```

The client comes from `AnthropicOkHttpClient.fromEnv()`, and iterating over the runner yields `BetaMessage` objects.